**Automatic resuming is no guarantee of completion**

SDK automatic resuming of Resumable Messages (Claude API, beta) continues paused turns, but the response that it returns can still be unfinished. That happens in two cases. The turn can reach the limit on resuming requests that was set when the client was created, or the turn can get no resumption token to continue with. The application therefore checks the last response before treating the answer as complete.